An internal auditor at a manufacturing firm already has an in-house dashboard that tracks how staff use business software. Claude is the one tool missing from it, and he would rather feed Claude usage into the system he knows than learn a new one.

For this goal, the Claude Compliance API is the fit. It exists so that organizations can monitor, audit, and meet compliance requirements for their Claude usage with their own tools. His dashboard can retrieve activity feed events, chat data, and file content programmatically. The firm must be an Enterprise plan organization or a Claude Platform customer in Claude chats. On Claude Enterprise, he asks the Primary Owner to turn the API on under Organization settings > API, since no other role in a standalone organization can enable it. Setup steps and endpoints are on Claude Platform Docs.